**I entered my OAuth callback URL on my Zoom General App. That's the only OAuth field I have to fill in, isn't it?**

Not quite: two OAuth fields are required. The Team Chat setup guide in the Zoom plugin (Anthropic's `knowledge-work-plugins` repository) lists the OAuth Redirect URL, which is your app's callback endpoint, and the OAuth Allow Lists, which must hold every URL Zoom should accept as a valid OAuth redirect. Its example redirect URL for local development is:

```
http://YOUR_DEV_HOST:4000/auth/callback
```

For production it shows:

```
https://yourdomain.com/auth/callback
```

An allow-list entry can be a complete URL, such as `https://subdomain.domain.tld/path/oauth/callback`, or a base URL, such as `https://subdomain.domain.tld`.